If a Claude Managed Agents session is rejected at creation on Claude Platform on AWS, and it combines a self-hosted environment with a memory store, that pairing explains the rejection. Claude Platform on AWS does not let sessions in self-hosted sandboxes attach memory stores. Running the session on a cloud environment allows the attachment on that platform. The self-hosted combination does work on first-party Claude Managed Agents, which permits memory stores with either environment type.